**Why do some plugin versions on our Activity Feed belong to a `system_actor`, with no creation event for the plugin anywhere?**

Those came from a Git synchronization. On the Compliance API Activity Feed for Claude Enterprise, versions stored by a Git synchronization are attributed to a `system_actor`, and a plugin that a synchronization creates emits only `claude_plugin_version_created`.

The two events have different triggers. `claude_plugin_version_created` fires when a version is stored. `claude_plugin_created` fires when a plugin is created by an upload, whether through the Plugins API or in claude.ai, or by an accepted request to publish. Git synchronization isn't among those triggers, so a count based on `claude_plugin_created` alone leaves out synchronized plugins.